Internal tooling is Sergei's job, and his backlog holds several small items: log which endpoint each Claude API request goes to, tie skill usage back to the plugin involved, find the workspaces for particular user profiles without filtering in his own code, and handle a few failures more precisely.

Version 2.18.0 (2026-12-07) of the Anthropic Python SDK added something for each:

- `APIRequest.path` for middleware, which suits his request logging
- `plugin_id` in organization skills analytics
- a `user_profile_ids` filter for listing workspaces
- the `storage_capacity_reached` error code on workspaces
- typed errors for the eligibility list methods, which arrived on beta user profiles in the same release

Sergei upgrades to 2.18.0 or later, reads `APIRequest.path` in his middleware, and passes `user_profile_ids` when he lists workspaces.